A team lead at a logistics company, Tomasz, is drawing up a list of what his four data engineers spend their time on. It includes writing scheduled pipelines, answering analysts' questions, wiring in transformation projects, working out where a table's numbers come from, and shipping changes to production. Before suggesting a plugin, he wants to see how many of those jobs it covers.

The Data Engineering plugin in the Claude plugin marketplace provides over 30 specialized skills, and they span five areas: DAG development, data analysis, dbt integration, data lineage tracing and Airflow deployment. A DAG is the form a pipeline takes in Apache Airflow, and lineage tracing follows data upstream or downstream across pipelines. Those five areas line up with Tomasz's list one for one. His engineers would use the plugin through plain requests such as "Trace the upstream lineage of the orders table".